What happens to an async result left empty after its `tool_reference` blocks are taken out depends on its role in the Claude Messages API conversation. A late result that ends the call stays and receives brief text in `content` describing how the call ended. An emptied progress update is dropped, and if its `user` message has nothing left, the request isn't sent until the call's next result is ready. Both edits resolve the 400 error ``a `tool_result` that holds a `tool_reference` block``.